**Migration note: moving a Claude API prototype off a laptop**

*Current state.* A Java summarizer has so far run only on its author's machine. She signed in once with `ant auth login`, and the `ant` CLI stored an access token locally. The code contains no credential, because the Claude SDKs locate that token without help: a client created with no arguments uses it, and in Java the client is created with `fromEnv()`. One condition applies: when `ANTHROPIC_API_KEY` is set, the SDK uses that variable and doesn't look for the CLI sign-in.

*Why the credential changes.* The Claude API identifies the caller of each request by its credential, and so far that caller has been the author. Organizations in the Claude Console (`platform.claude.com`) choose among CLI sign-in, Workload Identity Federation, App Attest, and a Developer API key according to where the code runs, and the summarizer is leaving her computer.

*Candidate targets.*

- **The Kubernetes cluster.** Kubernetes is an identity provider: it gives a workload a signed token saying what it is. That makes Workload Identity Federation the fit. The summarizer would act as a service account, a named identity in the organization that isn't a person, scoped to one workspace.
- **A rented server with no identity provider.** Federation has no token to work from there, so the summarizer would use a Developer API key, which reaches one workspace or several.
- **A cloud platform.** Calling Claude through Claude Platform on AWS, Claude Models on Google Cloud, Claude in Microsoft Foundry, or Amazon Bedrock means authenticating with that platform's credentials.

*Decision.* The summarizer goes to the cluster. An organization admin sets up Workload Identity Federation in the Claude Console.